Splitting a document into pieces and sending each piece to Claude separately is the pattern to avoid when you want to make efficient use of your usage limits in the Claude apps. How many messages you get depends on your Claude plan, and related work is better grouped together. So when you ask Claude to edit your writing, put the full text in a single message.